**Q: I haven't configured any subagents, yet Claude Code seems to be delegating to something called Explore. Where did that come from?**

Claude Code ships with built-in subagents, specialized assistants that run tasks in their own context. They are registered by default in interactive sessions, and Claude uses them automatically when appropriate, so no setup is needed.

The main ones are Explore, Plan and general-purpose. There are also helper agents for specific tasks: claude, statusline-setup, claude-code-guide and web-fetch. Every built-in subagent inherits the parent conversation's permission rules, and most run with a restricted tool set. Explore, for instance, can't use Edit, Write or NotebookEdit. You can restrict the built-ins with a deny rule or an environment variable.